"If storing my prompt costs extra, why would this save money?" asks the developer of a video-captioning agent that calls a tool every few seconds. He has seen a rate above the normal input price and is hesitant.

That rate belongs to prompt caching on the Claude API, and it applies to a small slice of each request. The prefix, meaning the system prompt, tool definitions and earlier turns that repeat, is billed at the cache-read rate in place of the input price. The read rate differs by model, and a resend costs a tenth as much or less. Only the new content in a turn pays the cache-write rate of 1.25x the input price.

Timing works in his favor too. The cache's default lifetime is 5 minutes and his loop's turns are seconds apart, so the discount covers most tokens on every turn.